Once an extraction request returns, the application needs to get at the extracted data. With the Claude Python SDK and structured outputs (schema-following responses), the request is made through `client.messages.parse` with a Pydantic model given as `output_format`. The parsed result then sits on the returned object, in the attribute `parsed_output`.

```python
import anthropic
from pydantic import BaseModel


class Invoice(BaseModel):
    customer_name: str
    total_amount: float


client = anthropic.Anthropic()
invoice_text = "Customer: Acme Corp, Total: $500.00"

response = client.messages.parse(
    model="claude-opus-5-6",
    max_tokens=4096,
    output_format=Invoice,
    messages=[
        {"role": "user", "content": f"Extract invoice data from: {invoice_text}"}
    ],
)

invoice = response.parsed_output
print(invoice)
```